The **Custom tier** label in the Claude Console appears for every organization on Claude Platform on AWS and on Claude Models on Google Cloud (Anthropic managed), whatever usage tier the organization really has. The monthly spend caps remain in force on both platforms: $500 USD for Start, $1,000 USD for Build and $200,000 USD for Scale. Some details work differently there, including how spend is counted and how the cap is raised.